`anthropic.BetaCompact20260112EditParam` is the edit type that turns on compaction, a beta Claude API context-management feature, in the Anthropic Go SDK. It is assigned, as a pointer to an empty struct, to the `OfCompact20260112` variant of an entry in `ContextManagement.Edits`. The same `BetaMessageNewParams` value also lists `compact-2026-01-12` in `Betas`.

```go
Betas: []anthropic.AnthropicBeta{"compact-2026-01-12"},
ContextManagement: anthropic.BetaContextManagementConfigParam{
    Edits: []anthropic.BetaContextManagementConfigEditUnionParam{
        {OfCompact20260112: &anthropic.BetaCompact20260112EditParam{}},
    },
},
```